Before forwarding an account brief to his director, Oleg, a sales engineer, rewrites it into the team's usual style and then checks every line, because he cannot tell which claims are solid and which are shaky. The cleanup eats most of the time he hoped to save.

Two habits in Claude Cowork lead to a better draft. For the style problem, Oleg drops a brief he likes into the working folder, the folder on his machine that Claude reads from and writes to, and Claude matches that example's structure and voice. For the review problem, he asks Claude to mark its uncertainty by adding this to the prompt:

```
flag anything you're not confident about
```

The flags show him where to look first when he reviews the draft.